**Testing and debugging an MCP server in a browser**

After writing a server for the Model Context Protocol (MCP), the protocol that connects Claude to external services and data sources, a developer needs a way to check that it works and to track down problems. Both tasks can be done from an interface that runs in the browser. That interface is built in, and its name is the MCP Server Inspector.